**Structured outputs and effort: two response controls**

Structured outputs and effort are Claude Platform features that govern different aspects of a response. Structured outputs concerns form: the developer supplies a JSON schema, and Claude's response follows it. Effort concerns quantity: it sets how many tokens Claude spends on a response, which trades thoroughness against token efficiency. One is chosen when the shape of the reply matters, and the other when the token spend does.